`client.Beta.Messages.New` is the Anthropic Go SDK method for Claude API calls that use compaction or context editing, both of which are in beta. It takes an `anthropic.BetaMessageNewParams`, whose `ContextManagement` field holds the edits to apply. The conversation history in that struct has a beta type as well, `[]anthropic.BetaMessageParam`.

```go
params := anthropic.BetaMessageNewParams{
    Model:     "claude-opus-5-6",
    MaxTokens: 16000,
    Betas:     []anthropic.AnthropicBeta{"compact-2026-01-12"},
    ContextManagement: anthropic.BetaContextManagementConfigParam{ /* edits */ },
    Messages:          []anthropic.BetaMessageParam{ /* ... */ },
}
resp, err := client.Beta.Messages.New(ctx, params)
```